**Q: I'm adding error handling around the Claude API's Get IP Allowlist call. Which endpoint-specific error codes should I branch on, and where do I find them?**

Read `error.details.error_code` in the response body. For `GET /v1/organizations/ip_allowlist`, which is in beta, three codes are defined:

- `organization_type_not_supported`, with HTTP status 400
- `ip_not_in_allowed_range`, with HTTP status 403, returned when the allowlist is enforced and the request came from an address outside it or from an unknown address
- `sandbox_egress_restricted`, with HTTP status 403

Two of these share status 403, so the status alone won't tell them apart; check the code. The endpoint can also return the API's general HTTP errors, so keep a fallback branch for those.